Two developers can spend very different amounts on the same coding tool when one picks a different model, works in a bigger codebase, keeps several instances running, or automates tasks. That spread is expected with Claude Code, because its charges are based on the API tokens consumed. Anyone who wants the price of a Pro, Max, Ultra, Team or Enterprise subscription should check claude.com/pricing, where those plan prices are listed.